Once a message has been sent, data has been deleted or an external API has been called, taking the step back is hard. A developer of a Claude API agent can put steps like these behind user confirmation, which works best when each one is its own dedicated tool with typed arguments that the harness handling Claude's tool calls can gate. The test used to pick out these actions is reversibility.